# How to gate unsandboxed Bash requests with `can_use_tool` (Python Agent SDK)

With the sandbox option `allowUnsandboxedCommands` enabled, the model can ask to run a command outside the sandbox by putting `dangerouslyDisableSandbox: True` in the tool input. Claude Code then evaluates permissions for the request. A command that runs this way has full system access, so the `can_use_tool` handler (your permission callback) has to check these requests carefully.

1. Write your authorization check. The stub below rejects everything.
2. Define an async handler that looks for Bash calls carrying the flag.
3. Supply the prompt as an async generator and pass the handler in `ClaudeAgentOptions`.

```python
import asyncio
from claude_agent_sdk import (
    query, ClaudeAgentOptions, PermissionResultAllow,
    PermissionResultDeny, ToolPermissionContext,
)

def is_command_authorized(command: str | None) -> bool:
    return False  # replace with your own logic

async def can_use_tool(
    tool: str, input: dict, context: ToolPermissionContext
) -> PermissionResultAllow | PermissionResultDeny:
    if tool == "Bash" and input.get("dangerouslyDisableSandbox"):
        if is_command_authorized(input.get("command")):
            return PermissionResultAllow()
        return PermissionResultDeny(
            message="Command not authorized for unsandboxed execution"
        )
    return PermissionResultAllow()

async def prompt_stream():
    yield {"type": "user", "message": {"role": "user", "content": "Deploy my application"}}

async def main():
    async for message in query(
        prompt=prompt_stream(),
        options=ClaudeAgentOptions(
            sandbox={"enabled": True, "allowUnsandboxedCommands": True},
            permission_mode="default",
            can_use_tool=can_use_tool,
        ),
    ):
        print(message)

asyncio.run(main())
```

On SDK versions earlier than 0.2.140, add one more piece: register a `PreToolUse` hook that returns `{"continue_": True}`, which keeps the input stream open for `can_use_tool`.

The handler judges only the requests that reach it, and some skip it. An allow rule like `Bash(curl *)` that approves the command is one such case, so review your allow rules alongside the handler.